**Staging a close package for the controller**

When an entity's period ends, its accruals, roll-forwards and variance commentary need to be prepared and gathered into a close package that the controller can sign off. In the Month End Closer plugin from the Claude marketplace, that job belongs to the component named `month-end-closer`. Daily reconciliation falls outside its intended use, since it is meant for period-end close.